Deciding what should happen to each agent when a multi-agent support app moves toward a single loop was the purpose of an audit dated 2026-10-09 in the support-desk example of anthropics/single-agent-loop-kit. Each agent received one of five kinds of verdict: `main`, `merge:<agent>`, `fold`, `as-tool` or `keep`. Next to it stand the reason in one sentence, the evidence, and a confidence level, which was high for six agents and medium for one. Claude Code wrote these down as the single loop plan, the `PLAN.md` of the example run named "as-tool".